**If I drop Zod from my Claude TypeScript project and feed `parse()` a plain schema instead, what do I give up?**

You give up response validation. `jsonSchemaOutputFormat()` lets `client.messages.parse()` accept a plain JSON schema for structured outputs with no Zod install, and the API returns a response that conforms to the schema.

```typescript
import { jsonSchemaOutputFormat } from "@anthropic-ai/sdk/helpers/json-schema";

const format = jsonSchemaOutputFormat({
  type: "object",
  properties: { summary: { type: "string" } },
  required: ["summary"],
  additionalProperties: false
} as const);
```

Pass `format` as `output_config.format`. The difference from `zodOutputFormat()` is that this helper doesn't validate what comes back. If your schema carries a constraint that the API doesn't support, such as `minimum`, a violation goes uncaught, so check those values in your own code.